A security administrator's organization has an internal rule against web lookups by Claude. She assumed that applying the HIPAA configuration on their Claude Enterprise plan would stop them, yet Claude still searches the web in Cowork tasks in Claude Desktop.

Web search in Cowork follows the organization's web search setting, and applying the HIPAA configuration doesn't change that setting. Turning off **Allow network egress** wouldn't help either, because web search doesn't go through the virtual machine where Cowork runs shell commands.

To turn it off for the whole organization, she asks an Owner to open **Organization settings > Capabilities** and turn off the **Web search** toggle under **Data sources**. This covers both chat and Cowork. A narrower option, for Cowork and the Code tab on managed computers, is the `disabledBuiltinTools` key in the Claude Desktop policy.